**We revoked Anthropic's permission on our KMS key and never touched the key itself. Can we recover from that, and is anything lost?**

You can recover. Removing Anthropic's access puts a customer-managed encryption key (CMEK) in the Unavailable state, the same state that disabling it in your key management service (KMS) produces. Restoring the access, or re-enabling a disabled key, moves it back to In use, and Claude regains access to the data the key protects. Two limits apply to the recovery. Requests that failed while the key was disabled aren't retried, so resend the ones you need. Disabling the key also doesn't pause retention periods; they keep running throughout.